**Q: Zoom Scheduler "Get user" endpoint, which OAuth scope?**

Either `scheduler:read:user` or `scheduler:read:user:admin`. Those are the two granular scopes listed for that endpoint in `skills/oauth/references/granular-scopes.md`, a reference file in the partner-built Zoom plugin for Claude in the anthropics/knowledge-work-plugins repository on GitHub. The file maps each Zoom API endpoint to the fine-grained OAuth scope strings that go with it. Take care not to confuse this Scheduler endpoint with "Get a user" under the Zoom User product, which has its own scopes starting with `user:read:user`. The Scheduler entry carries the `scheduler:` prefix and lists no `:master` variant.